Subskill 1, Intake & Assessment, is the first stage of the Prior Authorization Review Skill in Anthropic's Claude for Healthcare plugin. It collects the details of a prior authorization (PA) request: member, service, provider, and clinical documentation. It then extracts structured clinical data from that documentation, maps the clinical evidence to policy criteria, and performs a medical necessity assessment. The stage ends with a draft recommendation of APPROVE or PEND.